**Q: When Claude Desktop asks to fetch a web page, the highlighted button says "Allow all for this website". If I just hit Enter, am I approving the whole site?**

No. Pressing Enter always answers "Allow once", whichever choice is shown as the default. The highlight you see came with Claude Desktop v1.21459.0 (2026-07-14), which changed the web-fetch permission prompt to default to "Allow all for this website" when that grant is available. Where that site-wide grant isn't available, "Allow once" stayed the default. So under that release the displayed default and the Enter key can differ: Enter gives the one-time answer, and approving the whole website means choosing "Allow all for this website" yourself.